A data engineer named Mei uses Claude Code through the Anthropic API to work through long log exports, and she wants to know what a Haiku model costs when her prompts grow large.

Claude Code 2.1.293 (October 7, 2026) added Claude Haiku 5.5, with the model ID `claude-haiku-5-5`. In that release it became the default Haiku model on the Anthropic API. It came with 1M context and was priced at $0.10/$0.50 per Mtok (million tokens).

Prompt size matters for Mei's estimate. For prompts over 100K, the price was $0.50/$2.50 per Mtok, five times the lower figures. An export that fits within the 1M context of Claude Haiku 5.5 can therefore still fall under the higher price once the prompt passes 100K. She runs `claude --version` to check that she has 2.1.293 or later.